Setting up a second install with a new certificate option doesn't switch every machine on a Claude Enterprise MCP tunnel away from the old certificate authority (CA). Some still depend on the first install's CA: the Docker Compose hosts that you added. When the second install has passed its tool call test, treat it as the new first host, and remove and re-add each added host from it, working with that host's own name and directory.